# Visual Restraint and Verbal Restraint Compared

Anthropic's frontend-design skill, found in the claude-plugins-official repository, asks Claude for economy in both the look of an interface and its text. The link is explicit: copywriting should get the same intentionality and minimalism as spacing and color. The two sets of rules can be lined up point by point.

| Question | Visual design | Written copy |
|---|---|---|
| What does it answer to? | The client's brief | Making the design easier to understand and use, which the skill calls the one reason words appear |
| How is attention focused? | A single element is the memorable thing, and its surroundings stay quiet and disciplined | Each written element does exactly one job |
| What is removed? | Decoration that does not serve the brief | Filler |
| What is the stance on decoration? | Cut unless it serves the brief | Words are design content, not decoration |

The rules differ on flair. On the visual side, boldness is permitted but concentrated, under the instruction "Spend your boldness in one place." The skill adds Chanel's advice about looking in the mirror before leaving the house and removing one accessory.

For text, clarity outranks cleverness in every case. Copy describes what a thing is or does in plain terms instead of selling it, and the skill says that being specific and legible to new users always beats being clever. Adaptation to the project comes through tone, which stays conversational, uses plain verbs and sentence case, and is matched to the brand and the audience.